**CAISey: A Research Tool for the CAIS Platform**

CAISey is one of the entries in Anthropic's Claude marketplace, where its page sits at claude.com/marketplace/plugins/caisey and carries an "Add to Claude" link. Its stated function is to give users of the CAIS platform access to the data on alternative investment products that is made available on that platform.

The marketplace listing describes CAISey as "an AI-assisted research and information tool embedded directly into the CAIS platform." That description covers both the kind of product and its location. CAISey is presented as a tool for research and information, and it is presented as part of the CAIS platform itself.

The intended audience is narrower than investors in general. CAISey is meant for financial advisors who are also CAIS platform users. According to the listing, it helps those advisors quickly evaluate and compare alternative investment products, and the products in question are the ones available on the CAIS platform.

The listing also states where the content comes from and what form it takes. CAISey works with plain-language information, and that information is drawn from materials that asset managers have made available. Three parties therefore appear in the description: asset managers make the materials available, the CAIS platform is where the products are available and where CAISey is embedded, and financial advisors use CAISey to evaluate and compare those products.